**Timeline: From an Approved Issue to a Reset in riv2025-long-horizon-coding-agent-demo**

The archived Anthropic repository `riv2025-long-horizon-coding-agent-demo` runs a coding agent on AWS Bedrock AgentCore and coordinates it with 5 GitHub Actions workflows. They come into play in roughly this order.

1. **Polling.** `issue-poller.yml` runs on a cron schedule every 5 minutes. It looks for approved issues, detects stale sessions and triggers `agent-builder.yml`.
2. **Session start.** `agent-builder.yml`, triggered by `workflow_dispatch`, checks approval, acquires a lock and invokes an AgentCore session through `invoke_agent.py`.
3. **Pushes to `agent-runtime`.** This branch is the output target for the current build, and a push to it starts two workflows. `deploy-infrastructure.yml` runs CDK synth/test/deploy, writes `deploy-state` to SSM (AWS SSM Parameter Store) and triggers the frontend build. `deploy-preview.yml` builds the generated app, deploys it to S3/CloudFront and posts the URL to the issue.
4. **Issue closed.** `stop-agent-on-close.yml` stops the running AgentCore session.
5. **Reset.** An operator can clear the build with this command:

```bash
make reset
```

The reset deletes `agent-runtime` both locally and remotely. The branch is ephemeral, so nothing worth keeping belongs on it.

One part of this sequence was unproven when the repository's `ONBOARDING.md` guide described it. The CDK-first deployment flow depended on prompt changes enforcing "wait for CDK deploy before writing handlers". Those changes were committed in `3744400`, but as of 2026-02-20 they had not been tested in a live run. The guide said that they looked right, allowed that edge cases might remain, and asked developers to monitor the next live run closely for SSM polling activity in CloudWatch.